**Whiteboard notes: four early questions for a long-lived brainstorming chat**

A team is sketching a Python brainstorming assistant on `claude-opus-5-6`. It will use threshold compaction, the beta Messages API feature that summarizes older context into a `compaction` block once input tokens reach a trigger.

*Must the last exchange survive verbatim?* If so, the `compact_20260112` edit needs `"pause_after_compaction": True`, and the code reinserts those turns after the block. The team decides that a summary is enough for brainstorming, so it sets no pause and never rebuilds the message list.

*What does one turn look like?*

```python
response = client.beta.messages.create(
    betas=["compact-2026-01-12"],
    model="claude-opus-5-6",
    max_tokens=16000,
    messages=messages,
    context_management={
        "edits": [
            {
                "type": "compact_20260112",
                "trigger": {"type": "input_tokens", "value": 100000},
            }
        ]
    },
)
messages.append({"role": "assistant", "content": response.content})
```

Because the whole `response.content` list goes into the history, a `compaction` block is carried forward whenever one appears.

*Replies are short, so can `max_tokens` be small?* The same limit bounds the summary. A value sized for two-paragraph answers would leave a long summary without room. The team adopts 16000, the figure in Anthropic's compaction examples.

*Could a nightly token count compact idle chats?* It could not. `/v1/messages/count_tokens` accepts the edit and applies `compaction` blocks that the prompt already contains, but it never starts a new compaction. The team keeps it for measurement: it reports what a conversation effectively weighs after earlier compactions.